# Why MCP Needed Tasks: The Use Cases Behind SEP-1686

The Model Context Protocol (MCP) lets a host application give an agent access to tools that run on MCP servers. An ordinary tool call sends a request and waits for the response, which suits short work and strains under long work. SEP-1686, titled "Tasks" and created on 2025-10-20, proposed a task primitive for call-now, fetch-later execution. It is kept as a historical record of the experimental tasks feature in the `2025-11-25` specification; the draft specification moves tasks into the `io.modelcontextprotocol/tasks` extension (SEP-2663).

The proposal rested its case on use cases that Amazon had seen. Three of them show different kinds of strain.

**Code migration.** Amazon's migration and transformation tools ran jobs lasting from minutes to hours, depending on scope, complexity and validation requirements. To wrap them in MCP servers, developers divided each job into a `create` tool and a `get` tool. The model then had to keep track of state and poll again and again until the job was done.

**Test execution.** An MCP server in front of Amazon's internal test infrastructure had no way to run a suite and stream its logs at the same time, short of one tool call lasting hours. Such a call would time out on the client or on the server. As a result, agents could not look into failing tests until the whole suite had ended, potentially hours later.

**Multi-agent systems.** In an internal customer question answering system, agents that communicated through MCP waited on slower peers, and the delays cascaded. SEP-1686 answered this case by enabling host applications to poll select tool calls in the background without blocking agents.

From these cases and the others it described, the proposal concluded that production MCP deployments of this type really require a mechanism to actively track tool calls and defer their results.